"A huge unlock" is how Joe Tustin described working with each connected system's system and business owners on intended uses, needed data types and the way Claude could get access. Related groundwork came ahead of launch, when the team mapped the systems Claude would be connected to, identified the ones holding production data, and worked out how to keep observability. According to Anthropic's case study, this was the preparation for the rollout of Claude Cowork at the cybersecurity company Cyera, where Tustin is Principal Technologist for Applied AI.